A Claude support chatbot can be test-deployed as Python functions running inside Streamlit, a Python framework used for the chat interface. Moving from there to real-time customer support calls for two further pieces of work: wrapping the code in a simple API, and implementing a user-friendly web UI where people talk to the agent. The underlying requirement for that deployment is an API service.